# What the Anthropic Terraform provider leaves in state

Terraform records the infrastructure it manages in a file called state. With the Anthropic Terraform provider, which is in beta, everything you configure is written to state in plain text. Plan output displays those same values, and that includes plans posted as pull-request comments or printed in CI logs.

A common assumption is that marking a value as sensitive keeps it out of both places. The marking only covers one of them: the value disappears from plan output, and Terraform goes on storing it in state.

## Organization resources

When the configuration manages organization resources, state contains four kinds of information from them:

- How your workspaces and service accounts are laid out.
- Your federation issuers and federation rules.
- The identifiers of your encryption keys.
- The endpoint URLs and header names of your OpenTelemetry destinations.

A fifth kind is conditional. A configuration that uses the `anthropic_organization_user` data source or the `anthropic_organization_users` data source also brings members' names, emails, and roles into state.

## What a reader of the file learns

None of this organization data is a secret. Someone who opens the state file does, however, see which people and which service accounts can act in your organization. For example, a configuration that manages service accounts and federation rules and reads `anthropic_organization_users` produces a state file listing the service accounts, the rules, and each returned member's name, email, and role, all in readable text.